Sampling parameters (`temperature`, `top_p`, `top_k`) are validated according to the Claude API version. Version `2023-06-01` returns a 400 for an invalid `temperature`, which must be 0.0-1.0. Version `2026-10-21` returns a 400 for any `temperature`, `top_p` or `top_k`, on every model. Separately, Claude Opus 5.6, Claude Sonnet 5.6, Claude Opus 5.5, Claude Opus 5, Fable 5/5.1/5.2, Opus 4.8 and Opus 4.7 have these parameters removed and return 400 for them, though Claude Sonnet 5.6 can accept a default value before `2026-10-21`.